**Code review: a transcript exporter for the Claude Compliance API**

The pull request adds a job for a Claude Enterprise organization that saves transcripts of scheduled task runs. It uses the remote session list, which returns sessions (conversations with Claude) that run in the cloud. The author's plan is written as comments:

```text
# 1. Get all scheduled tasks from the Compliance API
# 2. Watch the Activity Feed for newly created or edited tasks
# 3. Skip tasks made in the unified Claude experience (not covered)
# 4. Export transcripts once, at the end of the project
```

**Step 1.** This call does not exist. The Compliance API has no endpoint for listing scheduled tasks, and none for retrieving or deleting one. Start from the remote session list and work with the sessions it returns.

**Step 2.** Please remove this watcher, since it would never fire. The Compliance API's Activity Feed stays silent when a user creates a scheduled task, and equally when the user edits or deletes it.

**Step 3.** The assumption is wrong. The remote session list returns cloud runs of Cowork scheduled tasks, and tasks created in the unified Claude experience are included. Skipping them would drop transcripts that are available.

**Step 4.** A single late export risks losing data. Users can delete a scheduled task whenever they choose, and the sessions from its runs are deleted with it. Change this to a recurring job so that the transcripts we must keep are exported on a regular schedule.

Requesting changes on all four steps.